**Q: Our Microsoft Foundry deployment is hosted on Azure, so everything from the Claude add-ins in Word and PowerPoint stays in Azure, right?**

A: Not everything. With an Azure-hosted Foundry deployment, Anthropic processes prompts and completions on Azure infrastructure and stores retained content there. Retained content includes content that Anthropic's safety systems flag for Anthropic to review.

Operational data that contains no prompts or completions is stored on Anthropic's systems outside Azure. Examples are safety classifier scores, identifiers, and usage and billing data. This applies whether Claude's Office add-ins reach Foundry directly or through a gateway. In both cases Anthropic operates the Claude models as an independent processor for Microsoft, and Anthropic's data use terms apply. Foundry deployments hosted on Anthropic differ: their prompts and responses are processed on Anthropic's infrastructure.